**`UserPromptSubmit` timeout**

`UserPromptSubmit` hooks in Claude Code get 30 seconds by default. The hook runs ahead of every prompt, and model processing waits until it finishes, so a hook that gets stuck stalls the whole session. When a handler legitimately needs longer than the default, give it more time by setting the `timeout` field in that hook's entry.